A shipping insurer runs its own service that scores documents against company rules. Its staff use claude.ai on a Claude Enterprise plan, and the engineer who owns the scoring service wants it consulted whenever someone drops in a file, early enough to stop the upload.

File checks, a beta part of Inference hooks, do this job. When a member uploads a covered file on claude.ai, Anthropic sends the file's details to the organization's AI security server, the service that returns verdicts on these requests. That server can allow or deny the upload before the file is stored or reaches Claude.

The engineer makes the scoring service act as the AI security server and turns on **Check files** and **Enforce verdicts**. Outside shadow mode and inside the rollout percentage, covered uploads then wait for its verdict. Some Enterprise organizations can't use file checks, so eligibility needs confirming first.